A developer at a startup that resells access to AI models wonders whether going through Amazon's cloud would leave her customers waiting for new features, and whether she would need yet another set of credentials to manage.

OpenRouter's experience speaks to both. Tomas Oliva, AI Platform Engineer, is quoted on Anthropic's Claude on AWS page saying that Claude Platform on AWS gave OpenRouter and its users direct access to the latest features of the native Claude API. On credentials, he said "we control access through the same AWS IAM credentials we use for other AWS services," IAM being AWS's identity and access management. Oliva also said the platform had delivered consistent performance on uptime, latency, and throughput, and that working directly with the Anthropic team helped OpenRouter move faster. These are his reports about OpenRouter's use.